**Connector approvals during scheduled task runs**

A connector gives Claude access to a tool your team uses, such as a calendar, email or CRM. When a connector tool needs your approval while one of Claude's scheduled tasks is running, two outcomes are possible. The run may wait for your answer, or it may finish without that tool. Scheduled tasks have their own approval mode, so open a task after creating it and check which mode is set.